Owners who describe a report in one sentence expect one answer back, not a field-by-field review. The report's definition is therefore displayed as one compact block, with one request for approval, and building follows. A correction from the owner is simply applied, and no second approval is sought. This confirm-once rule is Step 3 of the report-builder skill, which belongs to Anthropic's Small Business plugin in the anthropics/knowledge-work-plugins repository.